**Linking 3B workflow steps to third-party apps through Claude**

A workflow step on the 3B platform can be connected to a third-party app by Claude, which can also test the connection. Creating or publishing reusable Agent Skills falls under the same heading, "Manage connectors and skills." That heading comes from the Claude marketplace listing for the Tines 3B connector, whose tools include `connect_step_to_app`, `disconnect_step_from_app`, `get_connector_docs`, and `create_skill`.